**The `configs` object and toolset deferral**

`configs` is the object inside a computer use or browser use toolset entry (`computer_toolset_20260801` or `browser_toolset_20260801`) where `defer_loading` is set for each member tool. Setting `defer_loading` on the entry itself makes the Claude API reject the request. A toolset defers and expands as one unit, so the setting must resolve to the same value on every enabled member. When Claude discovers the toolset through the tool search tool, available on Claude 4.5 and later models, all enabled members load at once.